Under a red/yellow/green house scheme, `diligence-issue-extraction` (a skill in the corporate-legal plugin of Anthropic's claude-for-legal repository) defines its two lower severity levels as follows. Yellow (🟡) marks an issue that needs attention but can be solved, such as a consent that is required but likely obtainable, open source code requiring remediation, or employment classification risk. Green (🟢) marks an item noted for file: it is consistent with the reps, meaning the deal's representations, and calls for no action beyond the rep itself.